The upload works and the question is composed, yet a wine importer's Rust utility prints nothing useful. Its author keeps searching the file client for a method that would make Claude read the supplier's harvest report and answer.

In the Anthropic Rust SDK, the Files API client handles the files themselves, and asking about one is a Messages API call. `MessageCreateParams::new` builds the request, `client.messages().create(params).await?` sends it, and `.text()` on the response yields Claude's reply text.

```rust
let question = MessageParam::user([
    DocumentBlockParam::from_file_id(&file.id).into(),
    ContentBlockParam::text("Summarize this report."),
]);
let params = MessageCreateParams::new("claude-opus-5-6", [question], 16000);
println!("{}", client.messages().create(params).await?.text());
```

The request names the model `claude-opus-5-6` and passes the messages as an array, here holding the single `question`. The value `file` is the object returned earlier by `client.files().upload(upload).await?`.